A `<competitor>` XML template is one form of example output that a prompt can give Claude for competitor analysis. It nests a name, an overview, a SWOT block (strengths, weaknesses, opportunities, threats) and a strategy, and Claude is asked to fill the same structure for real companies.

```xml
<competitor>
  <name>Rival Inc</name>
  <overview>A 50-word summary.</overview>
  <swot>
    <strengths>- Bullet points</strengths>
    <weaknesses>- Bullet points</weaknesses>
    <opportunities>- Bullet points</opportunities>
    <threats>- Bullet points</threats>
  </swot>
  <strategy>A 30-word strategic response.</strategy>
</competitor>
```